**Q: Does "administrator" in Claude Platform OAuth mean only people with the Admin role? One of my teammates has Billing and I figured she doesn't count.**

She counts. Within Claude Platform OAuth, which is in beta, an administrator is a member of a Claude organization (an organization account with Anthropic) who holds the Admin role or the Billing role. Either role is enough to fit the term, so a member with Billing is an administrator in this sense even without Admin. This meaning applies only to Claude Platform OAuth, so don't assume the word covers the same two roles in other Anthropic products or features.